A grant-writing assistant builds its request bodies in one shared module, and its author assumes a second, AWS-specific copy will be needed for Claude Platform on AWS. The same parameters work there, so one module is enough, apart from the platform's listed feature limitations.

* Beta features are enabled with the standard `anthropic-beta` header.
* Agent Skills, both pre-built and custom, use the same `container.skills` parameter. The pre-built PowerPoint, Excel, Word and PDF Skills work without extra setup.
* Adaptive thinking and the effort parameter take the same parameters as on the Claude API.
* Extended thinking also carries over, but only on the models that support it.

What does change lies outside these parameters: the base URL, the authentication method and the `anthropic-workspace-id` header.